**Your span, the SDK span and the API span**

The API span is the innermost of three nested OpenTelemetry spans when a Claude API call is connected to an application's trace. A span records one operation. The outermost is one you open yourself, the SDK span from the Anthropic Ruby SDK sits within it, and the API span sits within the SDK span. This nesting comes from making the SDK call while your own span is open.

```ruby
tracer.in_span("summarize_issues") do
  # ... call the Anthropic SDK here ...
end
```